**Stopping tool calls in a replay without breaking thinking blocks**

A replay of captured Claude API requests should trigger no web search, code execution, MCP connector or harness tool, yet it must leave the compared history intact. On models with preserved thinking, such as Claude Mythos 5.1, thinking blocks are bound to the system prompt, tool set and earlier messages, so the fix needs a field outside those three. The `drop_block_probe.py` Python script uses one wherever a request declares tools: it sets `tool_choice` to `none`.